Claire, a computational biologist, uses Claude in chat to clean data and draft figure captions. It helps, but only while she sits there typing each next instruction; the moment she leaves for a meeting, the work stops.

The Claude Academy course AI Fluency for Scientists (beta) names this limit directly: in a chat, the user directs every step, so the AI saves time only while the user is there. Its part on working agentically shows how to hand over a whole workflow and how to know whether the result can be trusted. Learners finish that part with a tested skill that does part of their work the way they would, and an agent that reports on their field every week.